**Setting up Claude Opus 5 on Amazon Bedrock, and I copied `claude-opus-5` from my Claude API code. Is that the right ID?**

No. Amazon Bedrock uses prefixed IDs for Claude Opus 5, and there are two of them, one per Bedrock option:

| Platform | Model ID |
| :---- | :---- |
| Amazon Bedrock | `anthropic.claude-opus-5` |
| Amazon Bedrock (bedrock-runtime) | `global.anthropic.claude-opus-5` |

Pick `global.anthropic.claude-opus-5` if you call the model through bedrock-runtime, and `anthropic.claude-opus-5` for Amazon Bedrock otherwise. The plain `claude-opus-5` string that you copied belongs to the Claude API and several other platforms. One of those is Claude Platform on AWS, which is listed as a separate platform from Amazon Bedrock and keeps the unprefixed ID.